A marketing director at a logistics company has a folder of old decks and recorded sales calls. She wants one set of rules that an AI can follow when it writes for the company. The guideline-generation skill is built for that job. It belongs to Brand Voice, a partner-built plugin from Tribe AI for Claude Cowork, kept in the anthropics/knowledge-work-plugins repository on GitHub.

The skill generates LLM-ready brand voice guidelines, meaning guidelines written for a language model to use. It works from brand documents, sales call transcripts, discovery reports or what she tells it directly, and it transforms these raw materials into structured, enforceable guidelines. The output carries confidence scoring, so she can see how well each part is supported, and open questions covering whatever her materials leave unresolved.